With its default of 2, `maxRetries` gives each Claude API request up to three attempts in the Anthropic TypeScript SDK. Retries follow connection errors, timeouts, responses with status 408, 409 or 429, and 5xx server errors. A value of 0 on the client disables them everywhere, and a value in the second argument of `client.messages.create()` applies to that request only.

```typescript
const client = new Anthropic({ maxRetries: 0 });

await client.messages.create(
  {
    max_tokens: 1024,
    messages: [{ role: "user", content: "Hello, Claude" }],
    model: "claude-opus-5-6"
  },
  { maxRetries: 5 }
);
```